Diego, a freelance developer who looks after a law-school study app, ranks Claude models by how many tokens they handle. He adds fresh input to output, which skips everything stored for reuse or reused later.

A result from the Messages Usage API (`usage_report/messages`), in Anthropic's Admin API, carries more categories than those two. The Claude Cookbook's per-model Python example adds four: `uncached_input_tokens` (new input), `output_tokens` (Claude's responses), cache creation tokens (cached for reuse) and `cache_read_input_tokens` (previously cached tokens reused). Cache creation sits in a nested `cache_creation` object, as the sum of `ephemeral_1h_input_tokens` and `ephemeral_5m_input_tokens`:

```python
uncached = result.get("uncached_input_tokens", 0)
output = result.get("output_tokens", 0)
cache_creation = result.get("cache_creation", {})
cache_creation_tokens = cache_creation.get(
    "ephemeral_1h_input_tokens", 0
) + cache_creation.get("ephemeral_5m_input_tokens", 0)
cache_reads = result.get("cache_read_input_tokens", 0)
tokens = uncached + output + cache_creation_tokens + cache_reads
```

With `"group_by[]": ["model"]` in the request, Diego adds `tokens` to a running total under each result's `model` value.